**Files API: three jobs it suits**

The Files API on self-hosted Claude Managed Agents stores an uploaded image or document and lets any message refer to it by ID. It fits three jobs. One is giving an agent images or documents to read. Another is having an agent work on files inside its sandbox and return what it produces. The third is reusing a single upload over several messages or sessions. The feature is in preview and needs a file store before it works.